**ngrok plugin: documentation and resource tools**

The ngrok plugin in the Claude marketplace lists three tools whose names begin with `docs_` and two that act on resources:

```
docs_search
docs_get_page
docs_get_error
get_resource
delete_resource
```

The first three, `docs_search`, `docs_get_page` and `docs_get_error`, are its documentation tools. The last two, `get_resource` and `delete_resource`, are its resource tools. None of these five carries the `gw_` prefix found on the plugin's other listed tools.